**Logged my requests: most turns carry no mode reminder at all, though orchestration is on. Is something being skipped?**

Quiet turns are normal. In Anthropic's Python orchestration mode example for the Claude API, `ModeAgent._due_system_messages()` picks which mid-conversation system messages (available on supported models and platforms) accompany a user turn. It checks in this order:

1. If an exit is pending, it adds `MODE_EXIT`, the notice that the mode is off.
2. While the mode is on and not yet announced, it adds `MODE_ENTER`, the full mode text.
3. While the mode is on and already announced, it adds the one-line `MODE_REFRESH`, but only once `_turns_since_reminder >= TURNS_BETWEEN_REFRESHERS`.

When none of these apply, the method returns an empty list and the turn gets no system message. With the mode off, neither the entry text nor the refresher is sent.